Priya runs finance at a furniture distributor and spends most months pulling numbers, writing up why they moved, and chasing reviewers. Claude covers each of those steps once it has access to her team's finance tools and work. From her own numbers it can create variance commentary, a board update, or a budget summary, delivered as a doc, slides, or a dashboard. Her controller can then edit the draft directly or leave a comment asking Claude to make a change. The reporting template and account mapping live in a project, a space that holds files and instructions, so the output follows her rules. For work that returns on a cycle, such as a flash report after close or a weekly cash summary, she can save the request as a skill (a written procedure Claude follows for one task) or run it on a schedule.